A game studio's developer sees two Claude requests that fit none of the company's network rules. One, to `example.com/beta`, is refused. The other, to an unrelated host, succeeds.

Claude Tag (API in beta, Claude Enterprise only) decides unmatched requests by host in an environment that Anthropic hosts. The rules are domain entries in Bundles, checked at four precedence levels: channel, workspace, Slack defaults and wider. When neither an entry nor a credential matches, the request is refused if an allow entry at any of those levels restricts that host to certain methods or paths. The studio has an entry limiting `example.com` to `^/docs/`, which explains the refusal. An entry for `*` does not trigger this refusal, and neither does one restricted only by port.

Every other host falls to the environment's network access setting. The second request succeeded because that setting permits its host.